A small script matches inline policy names against a fixed list, and it reports two unknown entries. Its author works on a pet-insurance quoting tool built on Claude Platform and wrote it for a customer that keeps data in its own bucket. The list held guesses such as "anthropic-transcripts".

In the Enterprise Frontier Safeguards (EFS) Terraform setup file for Amazon S3, two policy names change with the bucket, because they end in the `bucket_name` variable:

```hcl
name = "anthropic-efs-transcripts-${var.bucket_name}"
name = "anthropic-efs-review-${var.bucket_name}"
```

The script should build those two names from the customer's bucket name. The media-erasure and verify policies can stay as literals, since they are always `anthropic-media-erasure` and `anthropic-verify`. These names can be read in the review-only published copy, while the customer runs only the file from the **Connect storage** dialog box.